**I want a quick chart of how many files people attach to Office agent turns, split by images versus documents. Do I have to add up individual upload spans?**

No, the root `agent.query` span already summarizes each turn's attachments. `file.upload.count` gives the number of files attached, and `file.upload.total_bytes` gives the total bytes uploaded. The breakdown by kind is in `file.upload.image_count`, `file.upload.document_count` and `file.upload.other_count`. These five attributes reach your custom OpenTelemetry collector only when the user signs in with a Claude account. File upload is a Claude platform feature, so spans from Amazon Bedrock, Google Vertex AI and gateway deployments omit them completely.